Managing a Postgres database in natural language from Claude Code is the purpose of one plugin in the Claude plugin marketplace. Four areas of work fall within its reach: managing the database itself, migrating schemas, running SQL queries and looking after connection strings. The plugin is called Prisma, and it is built as an integration over the Model Context Protocol (MCP).